**`setup.skip` on Argo CD: true or false? Claude Enterprise MCP tunnel, we supply our own CA.**

Both, in sequence. For the initial sync, if you reuse values that set `setup.skip: true`, change the value to `false`.

After that first sync, the **Your own CA** option (you create the certificate authority, and its key lives in the deployment) calls for `setup.skip: true` and a second sync. Without that value, later setup runs on Argo CD can hand running pods a certificate that the tunnel doesn't trust. The setting goes with your other chart values, under `helm.valuesObject` in the Application's `source` block. Continue once the pods are Ready.